`ListenersPanel`, found at `client/components/ListenersPanel.tsx` in the Listeners specification of the email-agent demo (anthropics/claude-agent-sdk-demos), is the frontend component that lists listeners, the demo's event-driven TypeScript scripts. Each row shows the listener's name, its description when one exists, and a button labeled Enabled or Disabled. A click on the button calls `toggleListener`, which sends a `listener_toggle` message to the server:

```typescript
ws.send(JSON.stringify({
  type: "listener_toggle",
  listenerId: id,
  enabled: newEnabled
}));
```